**A second effect of `CLAUDE_CODE_WEBFETCH_SILENCE_MS`**

`CLAUDE_CODE_WEBFETCH_SILENCE_MS` is the Claude Code environment variable that caps how many milliseconds the WebFetch tool waits with no data before failing. On Claude Code v2.1.359 or later it does one more thing: setting a value for it removes a 10-second connection limit on WebFetch.

```bash
export CLAUDE_CODE_WEBFETCH_SILENCE_MS="30000"
claude
```

The variable itself requires v2.1.333 or later, while the removal of the connection limit applies from v2.1.359. With `0` or a value above `60000`, a fetch can still time out after 60 seconds with no data.